**Q: Our whole organization is Legacy ZDR on Claude Platform, but one team would like to use CMEK. Do all the other teams lose zero data retention if we say yes?**

They keep it. An organization on legacy zero data retention (Legacy ZDR) can use customer-managed encryption keys (CMEK) in a workspace that it switches to **Standard data retention** (30 days). The organization's other workspaces stay on Legacy ZDR. So switch the workspace of the team that wants the key, and leave the rest as they are. Note that after the key is attached, retention can't be turned off in that workspace, and returning to no retention means creating a new workspace and moving the traffic.